## Telemetry missing from sessions outside the organization's connection

An OpenTelemetry collector that requires a token turns away data from Claude Code sessions that send to it while making model requests without the organization's Enterprise Admin Console connection. Those sessions have no inference token that they could reuse for the collector. The developer's terminal won't reveal the refusal, so delivery has to be confirmed on the collector's side: running `/status` in such a session still prints `configured to send to` in the **Telemetry** row.